One line per change, showing a snapshot ID and whether the file was `created`, `modified`, or `deleted`, is a quick way to inspect a note that an agent keeps across sessions. In Claude Managed Agents memory stores (public beta), those snapshots are memory versions. With `store` as the memory store and `mem` as the memory in question, a Python loop over `memory_versions.list` prints them:

```python
for v in client.beta.memory_stores.memory_versions.list(store.id, memory_id=mem.id):
    print(f"{v.id}: {v.operation}")
```